**Q: Is this a bug? A friend at another company gets asked a question when attesting in Security posture, but I never do, and last year's answers aren't showing.**

It may be intended behavior. Some data-handling settings, such as those of a HIPAA-ready Enterprise plan, can stop an organization from saving attestation comments, the written answers saved with attestations. In that case the Security posture page in claude.ai shows no comment box and requests no answer when someone attests. Answers saved before the settings applied remain stored, though the page hides them. Be careful with those older attestations: clearing one deletes its hidden comment, and attesting again can delete it if the save isn't refused.